**Q: Using Claude Code in VS Code on a Python project. Will `pip` hit my virtual environment, or do I have to activate it myself?**

Activation is automatic as of Claude Code 2.1.21. That release added automatic Python virtual environment activation in VS Code, ensuring that `python` and `pip` commands use the correct interpreter. The behavior is configurable through this setting:

```
claudeCode.usePythonEnvironment
```

The changelog marks the item with its [VSCode] tag, so the change was made for Claude Code in VS Code. If you want to adjust the automatic activation there, `claudeCode.usePythonEnvironment` is the setting to look for.